A warehouse software engineer has two tools. One sets a shelf's stock count to a given number, so running it twice with the same input changes nothing further. The other adds to the count, so every call has an effect. How can she tell clients about the difference?

MCP tools have an annotation for this, `idempotentHint`. In the MCP best practices reference of the mcp-builder skill, from the anthropics/skills repository, it is a boolean indicating that repeated calls with the same arguments have no additional effect. Its default is false.

She sets `idempotentHint` to true on the tool that sets the count and leaves the default on the tool that adds. Annotations exist to help clients understand tool behavior, but they are hints rather than security guarantees, so a client should not rest a security-critical decision on this value alone.